Writing ShopifyQL queries previously required technical expertise. A Shopify merchant can instead ask a question in natural language and have it converted into a ShopifyQL query, one of the ways complex requests are turned into actionable insights. Anthropic's enterprise AI transformation guide for retail says that Claude performs this translation inside Sidekick, Shopify's AI assistant.